**Does Claude Mythos 5.2 get fallback credit on Google-managed Google Cloud?**

*Short version please, plus whatever else is covered.*

Yes. Fallback credit, which cuts the cost of retrying a refused Messages API request on another model, is in beta on Claude Models on Google Cloud (Google managed) for ten models: Claude Fable 5.2, Claude Mythos 5.2, Claude Fable 5.1, Claude Mythos 5.1, Claude Fable 5, Claude Opus 5.6, Claude Opus 5.5, Claude Opus 5, Claude Sonnet 5.6, and Claude Sonnet 5.5.

The same ten models are supported in beta on the Claude API, Claude Models on Google Cloud (Anthropic managed), and Microsoft Foundry (hosted on Anthropic). On the Google-managed platform, the credit token is bound to your caller identity, since there are no workspaces.